**Looking at the Connectors tab of a Claude Enterprise custom role. What separates "Always allow" from "Needs approval"? Does one hide tools?**

Neither hides tools. Both make every tool on the connector available, and they differ in how calls get approved. Under "Always allow," members are able to set their own approval to "Always allow." Under "Needs approval," members have to confirm each call.

As for the layout, an All connectors row comes first, followed by a row for every connector your organization has added. Each row has a dropdown for its permission level. The dropdown has two further options: "Blocked," which hides the connector from members with the role, and "Custom," which lets you set each tool individually.